**Q: I have a bunch of MCP servers and plugins set up on my laptop. Why can't my Claude project's threads use any of them?**

Those threads are most likely running in the cloud. In Projects (public beta on Pro, Max, Ultra, Team, and Enterprise plans), Claude starts a thread for each task, and each thread is a cloud session unless you let Claude run it on your computer. A cloud thread doesn't have the skills, MCP servers, plugins, or tools that are installed only on your machine.

A thread that Claude runs on your machine through Remote Control does use what's installed there. To supply cloud threads instead, enable skills and plugins for your claude.ai account, connect MCP servers as connectors, and install command-line tools in the cloud environment's setup script.